A management consultant notices that her client's directors distrust papers offering only one path, and they also complain when a plan has no dates or measures. She is looking for a template that fixes both faults.

The last two sections of the `strategic-brief` command address them. The command is a prompt file in the chief of staff agent example of Anthropic's claude-cookbooks repository, and it asks Claude for the following:

```markdown
## Strategic Recommendation
- Recommended action plan
- Success metrics
- Timeline and milestones
- Risk mitigation strategies

## Alternative Options
- At least 2 alternative approaches
- Pros/cons of each
```

The Strategic Recommendation ties the action plan to success metrics, a timeline with milestones, and strategies for mitigating risk, which answers the complaint about dates and measures. Alternative Options sets a minimum of 2 other approaches, each with its pros and cons, so the directors have something to compare the recommendation against.